During a weekend game jam, participants upload design documents to a feedback bot powered by Claude. The organizer's developer keeps a spreadsheet of every upload and its date, intending to track by hand when each one stops being useful.

The Claude Files API has file expiration for this purpose, and it is expressed through `expires_in_seconds`, a value given in seconds. The developer converts the length of the event to seconds and uses that number in place of the spreadsheet.

The same API covers the rest of the bot's file handling: uploading files, downloading files and referencing a file in messages. It works for a documented set of supported file types, so the bot's accepted formats should be compared with that set. Expiration, the supported types and the other operations are described at `https://platform.claude.com/docs/en/build-with-claude/files.md`.